What a client stores from one call to the next is the difference between the two ways of reading the Compliance API Activity Feed on Claude Platform, since the `Activity` objects that come back are the same. Keeping a cursor from a response and passing it on the next request is called a cursor-driven incremental read. Periodically asking for a time range limited by `created_at.gte` and `created_at.lt` is called window polling.